`diffData` is the JavaScript array into which the playground skill's diff review template (anthropics/claude-plugins-official) parses a diff. Each entry has a `file` path and `hunks`; each hunk has a `header`, the `@@` line, and `lines`; each line has `type`, `oldNum`, `newNum` and `content`.

```javascript
const diffData = [
  {
    file: "path/to/file.py",
    hunks: [
      {
        header: "@@ -41,13 +41,13 @@ function context",
        lines: [
          { type: "context", oldNum: 41, newNum: 41, content: "unchanged line" },
          { type: "deletion", oldNum: 42, newNum: null, content: "removed line" },
          { type: "addition", oldNum: null, newNum: 42, content: "added line" },
        ]
      }
    ]
  }
];
```

In this sample, the deletion's `newNum` and the addition's `oldNum` are null.